Daniel, a backend developer, has Claude midway through a refactor when his administrator mentions that the restart delay on his runner is about to expire. He asks whether the work will be cut off mid-step.

His company runs a Claude Code self-hosted environment, in public beta on Team and Enterprise plans, with `--defer-shutdown-max-min <n>` on its runners (Claude Code v2.1.238 or later). When the `n` minutes after the first stop signal run out, the runner releases every session it still holds, idle or not. For a session in the middle of a turn, it first waits for the turn to end, and up to 60 seconds more for the turn's background tasks.

That wait has a limit: sessions still held when the post-release grace ends, 75 seconds later at defaults, are drained. If Daniel's session is released in time, it resumes on a fresh runner when he sends his next message.